A GitHub Actions condition such as `github.actor != 'dependabot[bot]'` skips a job for a bot, yet that job can still run on the bot's pull request. The cause is Claude's PR Steward: once the bot is listed for it, PR Steward's pushes and its label changes, both additions and removals, can trigger the workflow, which can then run the updated dependency. Review each job with a `github.actor` condition for a listed bot and find out what it has access to.